**Q: Checking my understanding: if I use `exclude` on an Anthropic telemetry destination and list no workspaces, it covers everything?**

A: Correct. The `workspaces` block of `anthropic_beta_telemetry_destination` in the Anthropic Terraform provider picks which of the organization's workspaces the destination covers, and it has three optional nested attributes: `all`, `exclude` and `include`. Without IDs, `exclude` covers all workspaces and `include` covers none.

Both `exclude` and `include` take `workspace_ids`, a set of at most 100 workspace IDs in the form `wrkspc_...`. The order of the IDs does not count.

```terraform
workspaces = { exclude = { workspace_ids = ["wrkspc_..."] } }
```